Skiers ask a resort's chatbot about lifts and rentals all day, and every call is supposed to open with the same resort handbook. The developer has printed token counts for an hour, sees zero reuse each time, and cannot tell which part of the prompt is to blame.

When `cache_read_input_tokens` is zero across repeated Claude API requests whose prefixes should be identical, a silent invalidator is breaking prompt caching: something changes the bytes without causing an error. The `usage` fields cannot locate it. Reads land only on positions where an earlier request wrote a breakpoint, so the fields show that the prefix broke (reads collapse, often to zero) but not where.

The developer should diff the rendered prompt bytes of two requests and find the first difference. On platforms that offer it, opt-in cache diagnostics can also localize the point.